Who is allowed to send API calls into a workspace when the organization runs on Claude Models on Google Cloud (Anthropic managed) or Claude Platform on AWS? The Claude Console isn't where that gets settled: on these two platforms nobody assigns members or workspace roles, even there. Access is granted in Google Cloud or AWS instead, through the provider's identity and access management system, known as IAM.